**Finding which tool ran in a Claude trace**

To pick out tool executions in OpenTelemetry traces from the Claude API or the Anthropic SDK, filter for the operation `execute_tool`, which `gen_ai.operation.name` carries on `anthropic.tool_use`, `anthropic.mcp_tool_use` and `anthropic.custom_tool_use` spans. The tool itself, such as `bash`, is identified in `gen_ai.tool.name`. Don't expect an MCP server name inside that value on API spans, because the API records the MCP tool's name without it. A failed MCP server connection on Managed Agents changes things: `gen_ai.tool.name` then holds the model-generated name, and only spans with Full content include it.